Could naming a workspace narrow an organization-wide login down to one project? The developer of a pottery-studio class scheduler tries it, adding `workspace_id` to the block that uses her `org:admin` profile.

The beta `anthropics/anthropic` Terraform provider on the Claude API doesn't allow that pairing: a provider block using an organization-level credential can't set `workspace_id`. The argument generally doesn't pick the workspace anyway; the credential does. Her admin block therefore stays like this:

```hcl
provider "anthropic" {
  alias           = "admin"
  organization_id = var.organization_id
  profile         = "admin"
}
```

A single exception exists from provider 0.2.0. An API key that isn't scoped to a workspace acts in the workspace that `workspace_id` names. An Admin API key doesn't count for this exception. For her Claude Managed Agents resources, she keeps a separate unaliased block with a workspace credential, such as a plain `ant auth login`.